`eas-observe` is the skill in the Expo plugin for Claude that is meant for anything related to EAS Observe, a paid EAS service. Its description includes adding `expo-observe` to an Expo project. For that task it names the `AppMetricsRoot`/`ObserveRoot` HOC (higher-order component), `markInteractive` and `ObserveInteractiveMarker`.